**Talking with Claude in a crowded or noisy place**

On a busy street or in a room where other people are speaking, Claude may hear more than one voice, and continuous listening is best suited to a single speaker in a quiet setting. The better choice there is to hold a button while talking and let go when finished, which controls when Claude listens. In Claude voice mode, a beta feature on all plans, that option is called push-to-talk mode, and it is the alternative to the default hands-free mode.